While reviewing a colleague's infrastructure code, a developer at a publishing house notices the same field name read from two places, once for a channel and once for its parent. She wonders whether one line was pasted by mistake.

It was not. The code uses `anthropic_beta_claude_tag_slack_workspaces`, a data source in the public beta Anthropic Terraform provider, whose `items.sources` block records the settings level that each setting's value comes from. Under `items.sources.model` and `items.sources.reply_mode`, the `slack_channel` level holds a read-only string, `slack_channel_id`, which is the channel's identifier and starts with `slch_`. The `slack_parent_channel` level holds an attribute with the same name, `slack_channel_id`. There it is the parent channel's identifier, and it also starts with `slch_`.

Name and prefix are identical, so the enclosing level tells her which channel is meant:

```
items.sources.model.slack_channel.slack_channel_id
items.sources.model.slack_parent_channel.slack_channel_id
items.sources.reply_mode.slack_channel.slack_channel_id
items.sources.reply_mode.slack_parent_channel.slack_channel_id
```